**The payment reminder handler's success path**

The `handler` of the payment reminder action template (`send_payment_reminder_acme`) in the email-agent demo from `claude-agent-sdk-demos` uses `context`, an `ActionContext` that supplies capabilities to handlers. It awaits `context.sendEmail`, raises a success notification at normal priority with `context.notify`, and returns a result whose `data` holds the sent message's ID and the invoice number.

```typescript
const result = await context.sendEmail({
  to: acmeEmail,
  subject: `Payment Reminder: Invoice ${invoiceNumber} - ${daysPastDue} Days Past Due`,
  body
});

context.notify(`Payment reminder sent to ACME Corp for ${invoiceNumber}`, {
  type: "success",
  priority: "normal"
});

return {
  success: true,
  message: `Payment reminder sent to ACME Corp for ${invoiceNumber}`,
  data: { messageId: result.messageId, invoiceNumber }
};
```